Fatima, a sysadmin at a marketing agency, plans to give each Claude for M365 user a personal LLM gateway token by saving it on their Microsoft Entra profile, since the gateway URL already sits there.

She should not. Extension attributes are directory data, not a secret store, and member users of an Entra tenant can by default read nearly all directory information. A credential stored on one user is likely readable by colleagues and by any application permitted to read the full profile. Whoever reads a gateway token can use the gateway as that user.

Attributes suit values that are not secret: URLs, regions, project IDs, and role ARNs. The rule holds with her own Entra app registration too, where she leaves out `azure_api_key` and any `otlp_headers` value containing a token. Per-user credentials belong in a bootstrap endpoint or are replaced by the user's Entra token.